### `Connection dropped` on every Claude Code request behind an LLM gateway

`Connection dropped` at the end of every request, when `ANTHROPIC_BASE_URL` already points at your LLM gateway, is a cue to check tool search support. By default, Claude Code sends `defer_loading` tool fields and `tool_reference` blocks, along with the `anthropic-beta` header that enables them. Verify that both your gateway and its upstream accept these tool search fields. Before v2.1.304, tool search was off behind a gateway unless you turned it on with `ENABLE_TOOL_SEARCH`.